Storing each assistant turn unmodified and resending it in the exact form the Claude API returned is how a conversation's thinking blocks should travel between requests. The reason is that, on models with preserved thinking such as Claude Sonnet 5.5, a block of earlier reasoning is tied to the `system` prompt, the `tools` and the messages in front of it. When a request runs into trouble with that tie, the failure to recognize reads `The block is bound to a different conversation`.